**Does any non-null `cache_miss_reason` mean my code altered the prompt?**

*I'm about to alert on all of them.*

Split them first. In cache diagnostics on the Claude API, `cache_miss_reason` is a discriminated union: its `type` field tells you which of six variants you received, and they fall into two groups.

| Group | `type` values |
| --- | --- |
| Identifies the first point where the request diverged from the previous one | `model_changed`, `system_changed`, `tools_changed`, `messages_changed` |
| No comparison was produced | `previous_message_not_found`, `unavailable` |

The four `*_changed` values name the part of the request to fix, so they suit a "prompt changed" alert. The other two don't locate a divergence, so track them separately.